Duplicate lines are appearing in a theater company's professional-development log. Its Python job asks the Admin API for recently changed Claude Academy records and appends whatever comes back.

Appending is the bug. The `updated_at_gte` filter on the enrollments list can return enrollments that haven't changed, as well as new versions of ones read earlier. An enrollment, which is one member's record in one course, keeps its `id` (such as `acen_01HXYZABCDEFGH`) when it changes, so the job should match on that value and overwrite.

```python
import anthropic

client = anthropic.Anthropic()
log = {}  # previously read enrollments, keyed by id

for enrollment in client.organization.academy.enrollments.list(
    updated_at_gte="2026-10-08T18:04:10.250000Z",
    order_by="updated_at",
    order="asc",
    limit=1000,
):
    log[enrollment.id] = enrollment
```

A repeated record now replaces its own entry. The endpoint is limited to Claude Enterprise organizations without HIPAA readiness enabled and takes an Enterprise Admin API key with the `read:academy` scope.